# Error reference: two 400 responses after switching to Claude Sonnet 5.6

Both errors below come from the Messages API when code written for an earlier model is pointed at `claude-sonnet-5-6`.

## `thinking.type.enabled` is not supported

```text
"thinking.type.enabled" is not supported for this model. Use "thinking.type.adaptive" and "output_config.effort" to control thinking behavior.
```

**Trigger:** the request sets a thinking budget, `thinking: {"type": "enabled", "budget_tokens": N}`. This affects code that comes from Claude Sonnet 4.6, Sonnet 4.5, Sonnet 4 or Haiku 4.5.

**Fix:** send adaptive thinking, in which the model determines when and how much to think, together with an effort level in `output_config.effort`. A `budget_tokens` value has no fixed equivalent among the levels, so begin with `medium` and compare two or three. Add `display: "summarized"` to the thinking configuration if the application still needs thinking text.

## "bound to a different conversation"

**Trigger:** the request returns a thinking block to the API, and something ahead of that block differs from before. The comparison, called the prefix check, covers the system prompt, the tools and every earlier message. Returning a 400 error is the default outcome of a failed check.

**Why it looks new:** Claude Sonnet 5, Sonnet 4.6, Sonnet 4.5, Sonnet 4 and Haiku 4.5 do not run the check at all, and Claude Sonnet 5.5 and Haiku 5.5 might accept the identical request. A history of success on those models says nothing about Claude Sonnet 5.6.

**Fix:** remove the edits so that conversations only grow at the end.

**Reproducing it:** send the request outside a batch. By default, a batch item that fails the check returns no error, and the API can drop the thinking blocks that failed.